A finance analyst at a design agency receives one total for the organization's Claude spend each month and splits it between client teams by hand, guessing from who worked on what. She asks an engineer for a script that breaks the numbers down properly.

The usage and cost reports fit this need, and the Anthropic TypeScript SDK covers the relevant options from version 1.20.0 (2026-12-10). That release added filtering and grouping by claude.ai Project to both reports, along with filtering and grouping by Project tag. It also added support for Project tags in the Admin API. The engineer upgrades to 1.20.0 or later, then groups the cost report by Project or by Project tag, or filters it to the ones the analyst names.

Version 1.20.0 made one further addition, unrelated to the reports: `delivery_health.traces` on beta telemetry destinations.